`edr_outcome_kind` is an attribute of `lam_vm_edr_extension_install_failed`, the event Claude Desktop sends when installing an EDR (endpoint detection and response) sensor in Claude's virtual machine doesn't complete. It says how the run ended: `switched_off`, `refused_host`, `refused_guest`, `script_failed` or `unknown`. The companion attribute `edr_outcome_reason` says why, within that kind, and is absent when Anthropic switched the integration off for every vendor. Each EDR install record also carries user attribution identity. Reason values can grow as Claude Desktop changes, so treat one you don't recognize as a failed install.